Priya maintains a Go tool for her team's customer-support agent. After each edit she pastes the agent's settings into a spreadsheet so she has some record of earlier states, and the spreadsheet is already out of date.

The Anthropic Go SDK (`anthropic-sdk-go`) can list an agent's versions directly. The method sits in the beta namespace as `client.Beta.Agents.Versions.List`, and it takes a context, the agent's ID and an `anthropic.BetaAgentVersionListParams` value.

```go
// params is an anthropic.BetaAgentVersionListParams
versions, err := client.Beta.Agents.Versions.List(ctx, agentID, params)
```

The call sends GET /v1/agents/{agent_id}/versions. It returns `*pagination.PageCursor[anthropic.BetaManagedAgentsAgent]`, a cursor-paginated page whose items have the same type as an agent. `List` is the only method under `client.Beta.Agents.Versions`, so Priya will find no `Get`, `New` or `Delete` there.